`docs/community/charter-template.mdx` is the copyable charter template for Model Context Protocol (MCP) groups, corresponding to Part 2 of SEP-2149 (created 2025-01-15, Final status). In the SEP's reference implementation, the Working and Interest Groups page links to it. Both the template page and the Working and Interest Groups page were added to `docs/docs.json`, where they sit under the Community → Governance navigation group.